**As far as I can tell, Zoom Contact Center makes you remove teams from a queue one by one. Is that so?**

It isn't. The Zoom Contact Center API has an operation for unassigning multiple teams in a queue: DELETE `/contact_center/queues/{queueId}/teams`, with operation ID `batchDeleteQueueTeams`. The one-at-a-time version also exists, as DELETE `/contact_center/queues/{queueId}/teams/{teamId}` (`deleteQueueTeam`), which unassigns the single team named in the path.

Going the other way, POST `/contact_center/queues/{queueId}/teams` assigns teams to the queue (`assignQueueTeams`). These three are the team operations that the Contact Center reference in the partner-built Zoom plugin for Claude lists under its Queues tag.